# Claude Code FAQ: accounts, settings, connections and diagnostics

**How do I see which account and model I am using?**
Run `/status`. It shows the account, model, working directory and version.

**I am signed in to the wrong account. What do I run?**
The pair `/login` and `/logout` handles authenticating, switching accounts and signing out.

**Can I change the model from inside a session?**
Yes. `/model` shows the active model and lets you switch it.

**Where do I change the theme or editor mode?**
Open `/config`, or its alias `/settings`. It covers configuration such as theme, defaults and editor mode.

**Can Claude work with our GitHub, Jira or database directly?**
It can if your team has MCP servers configured. MCP stands for Model Context Protocol, an open standard for plugging external systems, internal APIs included, into Claude as tools. Claude can then query those systems and act on them.

**Does `/login` manage authentication for those servers?**
The command for MCP server connections and their authentication is `/mcp`. Use `/login` for your own sign-in and for switching accounts.

**Something seems wrong with my installation. Where do I start?**
Run `/doctor`, which diagnoses install and environment issues.

**How do I tell Anthropic about a problem?**
Use `/feedback`, which also answers to `/bug`. It reports the issue to Anthropic with session context attached.

**A command listed here is missing for me. Why?**
A few commands vary by platform and plan. Type `/` on an empty prompt to see exactly what your setup offers.